**`client.Beta.Files.Upload` followed by `client.Beta.Sessions.New` (Anthropic Go SDK, beta)**

These two calls work as a pair when a Claude Managed Agents session needs a file. `Files.Upload` comes first and returns an object whose `ID` identifies the upload. `Sessions.New` comes second and mounts the file when that `file.ID` appears in the `Resources` field of `anthropic.BetaSessionNewParams`. The session also needs an agent that already exists and an environment ID.

```go
file, err := client.Beta.Files.Upload(ctx, anthropic.BetaFileUploadParams{File: csvFile})
if err != nil {
    panic(err)
}
session, err := client.Beta.Sessions.New(ctx, anthropic.BetaSessionNewParams{
    Agent:         anthropic.BetaSessionNewParamsAgentUnion{OfString: anthropic.String(agent.ID)},
    EnvironmentID: environment.ID,
    Resources: []anthropic.BetaSessionNewParamsResourceUnion{{
        OfFile: &anthropic.BetaManagedAgentsFileResourceParams{
            FileID:    file.ID,
            MountPath: anthropic.String("/data.csv"),
        },
    }},
})
if err != nil {
    panic(err)
}
```